A platform architect at an accounting firm is mapping out the types her team will meet when setting up browser automation. She wants to know whether settings can be overridden for one browser action at a time, and what those objects are called.

The beta Messages API of the Claude Platform defines a separate config override object for each of these browser toolset tools. `BetaBrowserReadNetworkConfig` holds the overrides for `read_network`, which returns recorded network requests. `BetaBrowserReadPageConfig` belongs to `read_page`, which returns the accessibility tree. `BetaBrowserRightClickConfig` goes with `right_click`, and `BetaBrowserScreenshotConfig` goes with `screenshot`, which captures the viewport. These config objects are distinct from the input types, such as `BetaBrowserScreenshotInput`, which describe the arguments in the `input` field of a tool call.